# Decision guide: limiting a background subagent in Claude Code

Claude Code runs subagents in the background by default, so first check what that mode leaves in place.

**What stays.** Every MCP tool stays, and so does `SubagentHandback` when the subagent reports through it. The built-in tools kept are:

- Files and code: `Read`, `Grep`, `Glob`, `Edit`, `Write`, `NotebookEdit`, `LSP` (unavailable to background subagents before v2.1.280)
- Execution: `Bash`, `PowerShell`, `REPL`
- Web: `WebFetch`, `WebSearch`
- Skills, plugins and tool lookup: `Skill`, `ListSkills`, `SearchSkills`, `ListPlugins`, `SearchPlugins`, `ToolSearch`
- Others: `TodoWrite`, `EnterWorktree`, `ExitWorktree`, `Monitor`, `TaskStop`, `SendMessage`, `Artifact`

Most other built-ins are dropped, inherited or listed in `tools` alike, so a design shouldn't count on them. Claude Code stays silent about the removal unless `tools` ends up resolving to nothing.

**If one MCP server should be off limits,** put `mcp__github` or `mcp__github__*` in `disallowedTools`. The subagent's other tools remain:

```yaml
---
name: local-only
description: Inherits every tool except those from the github MCP server
disallowedTools: mcp__github
---
```

**If no MCP tool should be available,** use `mcp__*` in `disallowedTools`.

**If a `tools` list should include one whole server,** add `mcp__github__*` to it.

**If only certain shell commands should be blocked,** use `permissions.deny` in settings with a rule such as `Bash(git push *)`. It binds subagents and the main conversation, and it is matched against the command text Claude writes. The same entry in `disallowedTools` would take Bash away from the subagent entirely.